On Monday a shopper asked a motorcycle shop about a model, got a price, and said the financing looked steep. On Thursday she writes again. The shop owner wants the assistant that answers to continue from there rather than ask her to start over.

Diego Chahuán, co-founder of the Chilean conversational AI startup Vambe, said this ability, context retention, "made a practical difference." In Vambe's Claude Platform case study he said: "Claude could pick up a conversation from three days ago and remember what was discussed, what prices were quoted, what objections came up. This meant fewer lost deals." The claim is his account of Claude running within Vambe's sales platform. The Claude versions named in the case study are Sonnet 3.5 and Claude Opus 4.5.